**Q: Air-gapped environment here. If I paste our public keys into the Claude federation issuer, what exactly do I paste, and what upkeep follows?**

Use the `inline` mode of Workload Identity Federation (WIF), and supply the `keys` array of JWK objects from your JWKS document, without the wrapper object:

```json
{ "type": "inline", "keys": [...] }
```

Anthropic makes no outbound request and uses `issuer_url` only to compare with the JWT's `iss` claim. The mode also suits self-managed Kubernetes clusters with cluster-internal issuer URLs, and teams that want explicit control over key rotation.

The upkeep is manual, because inline keys never refresh automatically. When your identity provider rotates its signing keys, update the issuer configuration with the new JWKS, or all token exchanges fail signature verification.